**Quick sanity check: we create user profiles, mark customers as ZDR-eligible, and we're done?**

Marking is only one piece, and it isn't the first. For a platform offering zero data retention (ZDR) on Claude to its end customers (its own customers), the work goes like this:

1. Check your end customers against Anthropic's eligibility criteria. One way to do that is to match them against Anthropic's eligibility list on your own systems.
2. Separate eligible traffic from all other traffic.
3. After you create user profiles, mark the end customers who are eligible.

Your plan leaves out the first two steps. The check tells you whom to mark, and traffic separation is its own task.